Picture a job that has been listing Safety Cases on Claude Platform without trouble until the day its organization joins a parent organization. From then on, the job receives 403 from the beta Safety Cases API. The cause is the age of its credential, because keys made ahead of the join no longer have access afterward. A newly created Console Admin API key fixes the problem.